A cloud engineer at a publishing house inherits several encryption key setups for the company's Claude organization. He wants to know which cloud each key lives in and whether any was tied to a particular user profile when it was added.

Both answers are in the `org_external_key_created` activity, which the Claude API's Compliance API feed records when a CMEK external key config is created.

```http
GET /v1/compliance/activities?activity_types[]=org_external_key_created
```

The `provider` field names the KMS provider backing the key. Its value is `"aws"`, `"azure"`, `"gcp"` or `"unspecified"`, so his script needs a branch for that fourth value. The optional `user_profile_id` holds the tagged ID of the user profile the key is bound to, and it is null when the key is not bound to one. He matches each activity to a config through its `external_key_id`.